**Q: I'm poking around the clinical-trial-protocol skill in the anthropics/healthcare GitHub repo. Does it cover the policy-type material, like deviations and publication rules, and how much does it write?**

It does. The skill's operations step, defined in `04-protocol-operations.md`, tells Claude to write four such subsections with target lengths. Section 10.10, Protocol Deviations, gets 30 lines. Section 10.11, Publication and Data Sharing Policy, gets 40 lines. Section 10.12, Conflict of Interest Policy, gets 30 lines. Section 10.13, Additional Considerations, gets 20-40 lines.

Whatever the skill generates is a preliminary protocol only. It does not constitute a determination or approval by the FDA or by an Institutional Review Board (IRB), and Anthropic's README for the skill says professional consultation is required.